Two teams at a logistics company are setting up agents. The first agent explores public shipping data and needs to reach sites nobody can predict. The second reconciles invoices and should talk to a single internal API and nothing else.

A cloud environment in Claude Managed Agents, the reusable template for an agent's container, offers two network policies that map onto these cases. The `unrestricted` policy gives full egress, meaning outbound traffic is open, except for a general safety blocklist. It suits the exploring agent.

The `limited` policy is deny-by-default. Nothing is reachable until the developer opts in through `allowed_hosts`, `allow_package_managers` or `allow_mcp_servers`. The invoice agent would use:

```json
{
  "networking": {
    "type": "limited",
    "allowed_hosts": ["api.example.com"]
  }
}
```

Since each session references one `environment_id`, the teams create separate environments, one per policy.